A sales operations head who sells to businesses is asked by her board what a convincing proof of AI spending would look like. One answer comes from Eric Pace, Head of AI at Cox Communications. In a Q&A with Anthropic published June 25, 2026, he said the moment that proves the investment paid off is the prospect-to-order agentic function Cox was building for B2B (business-to-business) marketing. That function goes full lifecycle against an entire segment; elsewhere in the interview Pace described an agentic system able to take a whole sales segment from the first signal to a closed order. People keep a defined role: "Not with humans at the helm, but with humans auditing the right parts of the flow." At the time of the interview the function was still being built.